Sofia is about to let a Claude agent sort a photographer's large image library. The agent's notes will sit on the same disk as the studio's settings files, and she wants a clear list of note requests to turn down.

She uses the Claude API's memory tool, where Claude sends commands with paths such as `/memories/rules.md` and her code does the file work. Her code should refuse a command if any of these is true:

- The path doesn't start with `/memories`.
- The path contains `..` or a backslash, since either can lead out of the folder.
- The file's real location is outside the memory folder. A symbolic link inside the folder can point anywhere, so she checks where the path really ends up.
- The command would delete or rename the memory folder itself, with every note in it.

By the second rule, `/memories/../config/settings.json` is refused.